One fast mode rate limit covers both Claude Opus 5.6 and Claude Opus 5.5 on the Claude API, provided the platform offers fast mode for both models. Fast mode is the option set with `speed: "fast"`, and its rate limits are separate from standard rate limits. Because the limit is shared, fast mode requests to either model use up the same allowance. When their combined traffic goes over it, the API returns a 429 error with a `retry-after` header.